`/v1/organizations/rbac_groups` is the path under which the Admin API keeps every group endpoint for Claude Enterprise (claude.ai), on the host `https://api.anthropic.com`. Two scopes on the Enterprise Admin API key control access. `read:rbac_groups` covers fetching a group and listing its members. `write:rbac_groups` covers creating, renaming and deleting groups, plus adding and removing members. A key with the read-only `read:org_audit` scope can also call the `GET` endpoints. Claude Console (Claude Platform) organizations do not have these group endpoints.